**Operations runbook: three alerts and what happened to the scripts**

An on-call engineer supports a report generator built on Claude Managed Agents (beta header `managed-agents-2026-04-01`) with async tools. The agent starts scripts that call tools, and the primary thread hands work to subagents, which have their own threads. In the alerts, "exhausted" means a `session.error` event whose `retry_status` has the type `exhausted`.

**Alert 1: idle with `retries_exhausted` just after the last waiting call was answered.**
If an exhausted error from outside a model request came as the server started the thread again, the idle event carries `retries_exhausted` although scripts are still open. The same happens when the error comes after the server resumes its work on a `running` thread. Those scripts won't carry on: the next time the thread runs, the server ends every one of them, including any that wait on you. Expect their open calls to be closed with `is_error` set to `true`.

**Alert 2: the turn ended on a safety check by Anthropic.**
This `session.error` event isn't a stop, the kind of halt after which scripts usually stay open. The server ends the thread's scripts and closes their calls. An answer sent for a closed call has no effect on that call.

**Alert 3: exhausted error because the Messages API can't accept a document.**
Check which thread reported it. On a subagent's thread, the server ends the scripts and closes their calls. On the primary thread, the error is a stop. The same split applies to an image, a URL or a file that the Messages API can't accept.

**For self-hosted sandboxes:** a worker can still run a call that the server closed, such as when it next claims the session, so a closed call doesn't guarantee that the action was prevented.